Local MCP servers are MCP servers that a member configures on their own computer to connect Claude to other tools. When a Claude Enterprise organization has applied the HIPAA configuration, the setting that brings Claude Code (local mode) and Cowork (local mode) under Anthropic's Business Associate Agreement (BAA), these servers remain available unless managed settings or the Claude Desktop policy turn them off. The BAA does not cover them, so members must keep protected health information (PHI) out of them.